**Gating `/deploy` and attaching a review checklist in Claude Code**

A team may want `/deploy` to be refused until an approval file exists, or want its review checklist handed to Claude whenever someone types the review skill's command. Claude Code handles both with a hook that fires when a typed command expands into a prompt. The first hook matches `deploy` and blocks when the file is missing, and the second matches the review skill and returns the checklist as `additionalContext`. Both are registered on the `UserPromptExpansion` event.